**Which ID goes in `session_id` when calling `handle_item()` for a self-hosted Managed Agents worker?**

*In my Python webhook handler I have a `work` object from the poller. I figured `work.id` is the session ID, so I'd pass it for both arguments.*

They are two separate fields. `work.id` identifies the work item and goes in `work_id`. The session ID is `work.data.id`. The complete call for a claimed item in Claude Managed Agents (beta) is:

```python
await client.beta.environments.work.worker(workdir="/workspace").handle_item(
    work_id=work.id,
    environment_id=environment_id,
    session_id=work.data.id,
    environment_key=environment_key,
    work_secret=work.secret,
)
```

Here `client` is an `anthropic.AsyncAnthropic` instance and `work` comes from `client.beta.environments.work.poller()`. The working directory is set on `worker()`, while the IDs, environment key and per-session secret are arguments to `handle_item()`.